Entrepreneurs who are attempting search engine optimization (SEO) for the first time are the beginners named in one Claude marketplace listing on claude.com. The plugin it presents is OpenSEO. By the listing's account, OpenSEO is approachable for these first-time users, and it is also "powerful to grow with you as you learn," so it claims to keep serving people as their SEO knowledge builds.